Two credential types cover most uses of the Anthropic Terraform provider on the Claude API. Workload Identity Federation is the one for pipelines and other automation. An `ant auth login` profile is the one for a person who runs Terraform at a terminal. Before setting up either, check which scope the resources in the configuration need, since that determines what the credential must grant.